# OAuth Profiles in the `ant` CLI

An OAuth profile is a saved login for the Claude API that takes the place of a static API key. The `ant` command-line tool creates one when you run `ant auth login`, which sends you to a browser, obtains a short-lived token and writes the profile to disk. Where no browser exists, as on a remote host, `ant auth login --no-browser` shows the authorize URL and waits for the code to be entered in the terminal.

Profiles live under the directory named by `$ANTHROPIC_CONFIG_DIR`. Its default is `~/.config/anthropic/` on Linux and macOS and `%APPDATA%\Anthropic` on Windows. Each profile is split across two files:

| File | Contents |
|---|---|
| `configs/<profile>.json` | settings |
| `credentials/<profile>.json` | tokens |

Once the profile exists, both `ant` and the Anthropic SDKs find it without further setup. An SDK client constructed with no arguments, a bare `Anthropic()`, can authenticate after login. Scripts that read `ANTHROPIC_API_KEY` themselves are a different matter: they look at the variable, not at the profile, so logging in does nothing for them.

Claude Code and the Claude Agent SDK resolve profiles in the same way as `ant`. There is one exception. If `CLAUDE_CONFIG_DIR` is set and that directory holds a profile of its own, named `claude-code-` followed by eight characters, they do not follow the shared resolution.

To see which credential source and which profile are in effect, run `ant auth status`. The command is a report for a person to read; its exit code should not be used in a script as a health check.